**Q: We operate a platform that serves Claude to our own end users. Can we just ask Anthropic to switch on Access Transparency for us?**

Not by request. Access Transparency, which records human access to covered content by Anthropic personnel as events on the Compliance API Activity Feed, is not available on request for platform deployments that serve Claude to their own end users.

Another route exists: attaching a customer-managed encryption key (CMEK) can turn Access Transparency on. Platforms that offer Enterprise Frontier Safeguards to their customers should instead follow that offering's guidance on when and where Access Transparency turns on. To work out what applies to your deployment, contact your Anthropic account representative and discuss your use case.